**How to lay out a C++/CLI wrapper solution for the Zoom Video SDK**

These steps follow the `videosdk-windows-dotnet-quickstart` layout shown in the "SDK Wrappers and GUI Integration" guide of the partner-built Zoom plugin, in Anthropic's knowledge-work-plugins repository. C++/CLI is the layer that lets C# code reach the native Zoom SDK on Windows.

1. **Set up the root.** It holds the Visual Studio solution `ZoomVideoSDK.CSharp.sln` and a `config.json` for runtime configuration.

2. **Place the SDK files under `sdk/x64/`.** C++ headers go in `h/`, static libraries (`.lib`) in `lib/`, and runtime DLLs (`.dll`) in `bin/`.

3. **Create the wrapper project, `ZoomVideoSDK.Wrapper`.** Its project file, `ZoomVideoSDK.Wrapper.vcxproj`, builds a dynamic library with the Unicode character set, and `CLRSupport` set to `true` is what enables C++/CLI:

```xml
<PropertyGroup>
  <ConfigurationType>DynamicLibrary</ConfigurationType>
  <CLRSupport>true</CLRSupport>
  <CharacterSet>Unicode</CharacterSet>
</PropertyGroup>
```

4. **Write the managed class** in `ZoomSDKManager.h` and `ZoomSDKManager.cpp`. The guide's example is `public ref class ZoomSDKManager sealed`, declared in the `ZoomVideoSDK::Wrapper` namespace. It is a singleton: one instance is created with `gcnew ZoomSDKManager` and handed out by a static `Instance` property. Three methods are public:

```cpp
bool Initialize(String^ sdkDllPath);
bool JoinSession(String^ sessionName, String^ token, String^ userName);
void LeaveSession();
```

5. **Add the C# front ends.** The layout has two: `ZoomVideoSDK.WinForms`, with `MainForm.cs` and `ZoomSDKInterop.cs`, and `ZoomVideoSDK.WPF`, with `MainWindow.xaml` and `MainWindow.xaml.cs`.